**How a self-hosted agent gets an access token for an MCP server**

To call a protected MCP server, an agent in a self-hosted Claude Managed Agents deployment needs an access token from an OAuth authorization server. One way to get it starts with the deployment signing a JSON Web Token and exchanging it at that authorization server. This exchange depends on setup on both the authorization server and the MCP server. The signed token that starts it is called a workload authorization grant.